**Q: Claude Code says my MCP server "needs additional permissions" and names a scope. My token already lists that exact scope, so this must be a bug, right?**

Not necessarily. An MCP server can refuse a tool call with HTTP 403 `insufficient_scope` to ask you to authorize a scope (a named permission), and sometimes it asks for one your token already lists. Claude Code reports the refusal and names the scope:

```text
MCP server "<name>" needs additional permissions (scope: "<scope>") — run /mcp to re-authenticate
```

Run `/mcp`, select the server, and authenticate again from its menu. This wording appears from v2.1.274; earlier versions showed different messages for the same refusal.